The remote backend for Anthropic Terraform provider (`anthropics/anthropic`) state is the remote location where Terraform keeps its record of managed objects, and it has a checklist to meet. It should be:

* encrypted
* versioned
* access-logged
* access-controlled
* equipped with locking
* readable only by the pipeline that applies the state

Keep state in such a backend, and never commit `.tfstate` files.